**A brand-new EFS workspace writes only to my bucket from the first request, correct?**

Not necessarily. With Enterprise Frontier Safeguards (EFS, beta) on Claude Platform, your choice under **Sealed Safety Data storage** has to take effect first. Until then, Sealed Safety Data (encrypted prompts, responses, and model reasoning) might go to Anthropic-managed storage. New workspaces are affected, and so are organizations with Legacy Zero Data Retention (ZDR). The exception is an existing Legacy ZDR workspace getting its first bucket.

Send only test requests with no sensitive data, watch for the first new object under `slab/` or `safeguards-data/slab/`, then wait 10 more minutes. If another workspace already writes to that bucket, new objects don't show that this change took effect, so ask your Anthropic account team before sending real traffic.